Claude Data (formerly Claude Dashboards) had different defaults by plan when Anthropic announced its general availability. On Team plans it was already on by default. On Enterprise plans it was set to turn on by default on November 20. Admins can change that setting at any time in Organization settings > Artifacts.